**Before I get access set up, I'd love to see what real-looking role data from the Claude API's Get Compliance Role call is like. Any sample?**

Anthropic's example 200 response for `GET /v1/compliance/organizations/{org_uuid}/roles/{role_id}` shows an administrator role. Its `name` is "Organization Admin" and its `description` is "Full administrative access to organization settings and members":

```json
{
  "id": "rbac_role_01SGBg3kEnZrdsVR2QmyJbvD",
  "created_at": "2025-03-12T18:22:41.123456Z",
  "description": "Full administrative access to organization settings and members",
  "name": "Organization Admin",
  "updated_at": "2025-03-14T09:05:17.456789Z"
}
```

These are sample values. Your own call returns the name and description of whichever role you identify with `role_id`. Both timestamps are filled in here, but `created_at` and `updated_at` can each be null.